**Calling Poll for Work with curl**

Poll for Work, the beta Claude API endpoint that long polls a self-hosted sandbox environment's work queue, can be called with curl against `api.anthropic.com`. The environment ID goes in the path, and the API key goes in a bearer `Authorization` header:

```bash
curl https://api.anthropic.com/v1/environments/$ENVIRONMENT_ID/work/poll \
    -H 'anthropic-version: 2026-10-21' \
    -H 'anthropic-beta: managed-agents-2026-04-01' \
    -H "Authorization: Bearer $ANTHROPIC_API_KEY"
```

This call is shown for reference. The pre-built environment worker in the SDKs and CLI invokes the endpoint automatically.